# How to take a Managed Agents session from creation to cleanup in Python

These steps use the beta `client.beta.sessions` namespace of the Anthropic Python SDK. In the code, `client` is the SDK client and names ending in `_params` stand for the request parameters you supply.

**1. Create the session.** `client.beta.sessions.create(**params)` posts to `/v1/sessions` and gives you a `BetaManagedAgentsSession`. To read it later, call `retrieve(session_id)`, a GET on `/v1/sessions/{session_id}`. To change it, call `update(session_id, **params)`, a POST on that path. Both return the same session type.

**2. Attach a resource.** The method is named `add`, not `create`. It posts to `/v1/sessions/{session_id}/resources` and returns a `BetaManagedAgentsFileResource`. Listing the session's resources yields `SyncPageCursor[BetaManagedAgentsSessionResource]`.

```python
client.beta.sessions.resources.add(session_id, **resource_params)
attached = client.beta.sessions.resources.list(session_id)
```

**3. Send and read events.** `send` and `list` share the path `/v1/sessions/{session_id}/events`, using POST and GET respectively. `stream` uses GET on `/v1/sessions/{session_id}/events/stream`.

```python
sent = client.beta.sessions.events.send(session_id, **event_params)
page = client.beta.sessions.events.list(session_id)
stream = client.beta.sessions.events.stream(session_id)
```

Here `sent` is a `BetaManagedAgentsSendSessionEvents`, `page` is a `SyncPageCursor[BetaManagedAgentsSessionEvent]`, and `stream` is a `BetaManagedAgentsStreamSessionEvents`.

**4. Archive or delete.** Sessions support both operations. `client.beta.sessions.archive(session_id)` posts to `/v1/sessions/{session_id}/archive` and hands back a `BetaManagedAgentsSession`. `client.beta.sessions.delete(session_id)` sends DELETE to `/v1/sessions/{session_id}` and returns a different type, `BetaManagedAgentsDeletedSession`.